A security guidance plugin, once installed, has Claude review the conversation and the code as it goes. According to Anthropic Deputy CISO Jason Clinton's July 21, 2026 article, Claude then suggests security improvements and addresses common vulnerabilities in the same session in which it generates the code. Clinton reported that Anthropic's code-stage security reviews had moved to this point, taking place while Claude writes the code.